A tech lead named Tomás is splitting a desktop meeting project among four engineers and needs a sensible way to divide the work. The app embeds Zoom through the Meeting SDK Electron wrapper, and he wants to know what its main parts are.

The architecture guide for Meeting SDK Electron in the partner-built Zoom plugin, found in Anthropic's knowledge-work-plugins repository on GitHub, names five core layers:

- the `zoom_sdk` bootstrap/auth wrappers
- a meeting service facade, meaning a single front for meeting operations
- feature controllers, such as audio, video and chat
- settings service/controllers
- optional modules, such as whiteboard or webinar

Tomás can use that list as his map. One engineer might take the `zoom_sdk` startup and authentication code, another the meeting service, a third the feature controllers, and the fourth the settings along with whichever optional modules the app needs.